A volunteer coordinator at a food bank opens a brand-new Slack channel for a weekend drive and tags `@Claude` before anyone has set anything up for that channel or its workspace. She wonders whose settings will answer her. According to the config-guide skill in Anthropic's claude-tag-troubleshoot plugin, the answer is the org-level agent. An agent is @Claude's unit of identity, carrying its configuration, and every organization has exactly one agent at the organization level. Narrower overlays, called agent scopes, can be bound to a Slack workspace or a single channel. When none of them matches, a bare `@Claude` mention resolves to the org-level agent. Since her channel and workspace have no scope of their own, the coordinator's message is handled with the organization's settings, and there is only one such set to check.